**Gateway login keys in `managed-settings.json` seem to be ignored on Windows and macOS**

*We push some Claude Code settings by Group Policy on Windows and a configuration profile on Macs. I assumed the JSON file would fill in the rest, so our Claude apps gateway keys live only there. Was that wrong?*

Yes. When settings arrive through Group Policy on Windows or a configuration profile on macOS, Claude Code ignores most keys in `managed-settings.json` by default. Copy all of the file's keys into that policy or profile, including the login keys `forceLoginMethod` and `forceLoginGatewayUrl` that point `/login` at the gateway.

Don't retire the file once you've done that. Continue deploying it, since Claude Code on Windows can use it when it can't read the registry.